Model inference in Claude Desktop can go through a provider that an organization configures for itself. Claude Platform on AWS and Claude Models on Google Cloud (Anthropic managed), both available from version 19.9903.0, are two examples of such providers. Anthropic's name for running the desktop product with this routing is Claude Desktop on third-party (3P).